**Where the agent finds its prompts: `PROJECT_ROOT` in the long-horizon coding agent demo**

Anthropic's archived repository anthropics/riv2025-long-horizon-coding-agent-demo, made for AWS re:Invent 2025, runs `claude_code.py` as a subprocess while an outer loop in `bedrock_entrypoint.py` monitors it. The script needs a `prompts/<project_name>/` directory and chooses where to look with this line:

```python
current_dir = os.environ.get('PROJECT_ROOT', os.getcwd())
```

Without `PROJECT_ROOT`, it searches the working directory. For the spawned subprocess, that directory is the cloned target repo, for example `/app/workspace/agent-runtime`.

Whether the search succeeds depends on which repo was cloned. The original harness repo has `prompts/` committed, so a clone of it gives the subprocess what it needs. The intended deployment pattern uses a separate target repo, typically a thin one holding only `.github/` workflows. In that arrangement the prompts are baked into the Docker image at `/app/prompts/`, while the subprocess starts in a clone that has none.

LEARNINGS.md names the unset variable as the root cause of sessions that completed in about 7 seconds with no code. `SessionManager.get_project_prompts_dir()` raised `FileNotFoundError`, and `main()` returned at once with exit code 0. The monitoring loop noticed that the subprocess had exited and called `release_github_issue()`, which put the `agent-complete` label on the issue.

The fix applied in `bedrock_entrypoint.py` points the subprocess at the image:

```python
# In run_agent_background(), in the env setup block:
env['PROJECT_ROOT'] = '/app'
```

Prompts are then found whether or not the target repo contains them. LEARNINGS.md lists a root fix as still needed: either `claude_code.py` should fall back to `/app` rather than the working directory, or `bedrock_entrypoint.py` should always set `PROJECT_ROOT` explicitly.